A corporate secretary has a board meeting on Thursday and only a half-page list of topics scribbled by the CEO. She wonders whether that is too thin to start drafting the record of the meeting.

It is enough. The board-minutes skill in the corporate-legal plugin of Anthropic's claude-for-legal GitHub repository says that even a rough agenda is enough to structure the minutes. In Step 3, called Materials, the skill tells Claude to ask for the agenda and any pre-read materials, along with any board slides or management presentation. These documents matter because they are the source for the agenda items and for any resolutions.

She can share the CEO's list first. If slides or a management presentation exist, she uploads those too, and the skill has Claude use them to fill in the agenda item summaries.